A nonprofit's digital librarian has inherited hundreds of loosely sorted campaign images in Frontify. Before tidying them with Claude's help, he wants to see which sorting and labeling operations are on offer.

The Frontify plugin's listing in the Claude marketplace says users can sort files into folders or collections and apply metadata, the descriptive information attached to a file. Its tool list includes eight names for this work.

Four concern structure: `frontify_create_folder`, `frontify_create_collection`, `frontify_add_collection_assets` and `frontify_create_project`. Four concern what is attached to assets: `frontify_add_asset_tags`, `frontify_add_asset_targets`, `frontify_add_custom_metadata` and `frontify_create_custom_metadata_property`.

Going by the names, creating a collection and adding assets to it are separate tools, as are creating a custom metadata property and adding custom metadata. Grouping his spring campaign images would therefore map to `frontify_create_collection` followed by `frontify_add_collection_assets`.